**Where does the "Applied balance" on a Claude API invoice come from? We never asked for anything to be applied.**

You don't need to ask, because an existing balance on your account is applied to the invoice automatically. That balance comes from one of two places. In the first case, a previous invoice totaled less than $0.50, which is the minimum amount Anthropic's billing system can charge, so it rolled into this invoice. In the second case, your account carried a credit, for example from a credit note or an overpayment, and the credit was applied automatically. To work out which one you're seeing, look for an earlier invoice under $0.50, a credit note, or a payment larger than what you owed.